A vendor of vineyard harvest-planning software installs its product in whichever cloud each winery already uses. Its assistant works with the reasoning that Claude returns ahead of an answer, and the sales team needs to know where that can be promised.

That reasoning arrives in thinking blocks, and the feature's status is stable on every one of these platforms:

- Claude API
- Amazon Bedrock, including Amazon Bedrock (bedrock-runtime)
- Claude Platform on AWS
- Claude Models on Google Cloud, both Anthropic managed and Google managed
- Microsoft Foundry

A winery on Microsoft Foundry and a winery on Amazon Bedrock therefore both get a stable feature. Thinking blocks are also eligible for zero data retention (ZDR), although restrictions apply to Covered Models.